# `parentSettingsBehavior: "merge"` for Code in Claude Desktop on 3P

`parentSettingsBehavior` is a key in Claude Code managed settings. With the value `"merge"`, the restrictions configured in Claude Desktop on third-party (3P) apply to Code sessions in addition to the Claude Code policy that an administrator deploys. Claude Desktop's policy values are layered under the Claude Code policy.

```json
{
  "parentSettingsBehavior": "merge"
}
```

This example goes in `managed-settings.json`. It requires Claude Code v2.1.133 or later, which Claude Desktop on 3P includes. Claude Code never merges the output of a `policyHelper` with Claude Desktop's values.